**Judging a new model on your own tasks in minutes**

When a new AI model is released, its public scores reveal little about how it will handle a particular scientist's work. A personal benchmark that can be rerun answers the question directly, showing within minutes whether the newcomer is better at the tasks that person values. Building one is the goal of "Set benchmarks for the progress that matters to you," in Claude Academy's AI Fluency for Scientists (beta).